**Lasting 404s on message reads: AWS and Google Cloud causes**

A lasting 404 on a Safety Cases API message read (a request to read a flagged message) has several possible causes on Claude Platform on AWS or Claude Models on Google Cloud (Anthropic managed):

* You sent the message with a user profile.
* You sent it before the workspace started using its safety data bucket.
* You sent it before message reads became available on your platform.
* The message has no stored copy.

For a message without a stored copy, the read can return either the 404 error or no content.